**Is a cheaper model the first move for a costly agent?**

An agent that costs too much per completed task on the Claude API invites a swap to a lower-priced model, but another test belongs ahead of that swap. The same model can be run with less thinking and shallower tool use, and the results scored on an eval to see whether quality holds. The control for this is the effort parameter, available only on models that expose it. Its levels are swept first, and model choice is examined afterward.